**Q: I assumed schema enforcement arrived with the Opus 5 generation. An old service of ours is pinned to Claude Opus 4.5. Must we upgrade it to get reliable JSON?**

No upgrade is needed for that. Structured outputs, the Claude API capability that holds a response or a tool's inputs to a JSON schema, works on Claude Opus 4.5. The full Opus list is Claude Opus 5.6, 5.5, 5 and 4.8, plus the earlier Claude Opus 4.7, 4.6 and 4.5.

Use `output_config.format` for the response format and `strict: true` for tool inputs. If you later move that service to Claude Opus 5.6, review the schema first: that model returns a 400 for keywords that aren't part of JSON Schema, such as OpenAPI's `nullable`.